**Using Opus for plan mode and Sonnet for the rest in Claude Code**

A Claude Code user may want Opus while in plan mode and Sonnet for everything outside it. Version 1.0.77, dated August 14, 2025, offered that split as a single option: Opus was limited to plan mode, and Sonnet handled all other work. The option was found in `/model`, and its name was Opus Plan Mode.